An in-house IP counsel receives more promising ideas from engineering than she can pay to file, and she wants screening memos that reflect that limit. The ip-legal plugin in Anthropic's claude-for-legal repository handles this through the filing budget posture recorded in the practice profile. Its invention-intake skill describes three postures. Aggressive means filing everything that passes the screen. Selective means filing the best few. Minimal means filing only what the business needs to protect. The skill states that the posture shapes the recommendation in its output, so Claude reads it before looking at the disclosure. If this counsel intends to file only her strongest handful of inventions, her posture is selective, and that is what belongs in the profile at `~/.claude/plugins/config/claude-for-legal/ip-legal/CLAUDE.md`.